**Two problems on long Claude Code runs: it stops before the job is done, and my key instructions fade after the context gets compressed. Fixable?**

Both have a matching hook. Hooks in Claude Code deterministically run logic at set points in the agent lifecycle.

For the first problem, use the `Stop` hook. It can run deterministic checks on a long task, or nudge Claude to keep going.

For the second, use the `PostCompact` hook. It can re-inject your critical instructions after context compression, so the rules you depend on are put back into the conversation.

The simplest way to set these up is to ask Claude to add the hooks for you.